**Q: I finished customizing a Claude plugin. Is it live automatically? And is it stored only on this laptop?**

It isn't added until you save it. When a customize session finishes, Claude shows a summary of what changed and presents the plugin as a file card in the conversation. Because a plugin is a folder of plain-text instruction files, you can click through any of them and read exactly what a skill will do before you commit. Then click **Save plugin** to add it to your account.

As for storage, it's not tied to the laptop. Plugins you add in Claude on the web or in Claude Desktop are saved to your account, not to your computer.